**My personal Claude account closes after I move to my employer's org, so the iPhone subscription stops billing automatically, right?**

It doesn't. Migrating a personal Claude account to a Team or Enterprise organization neither cancels nor refunds a Pro, Max, or Ultra subscription bought through the Apple App Store. Apple doesn't allow third-party cancellation, so Anthropic can't end it for you.

Cancel the subscription yourself in your Apple ID settings. Until you do, Apple keeps charging you, even after the personal account has closed. Any refund also has to be requested from Apple.